Steerability, in Anthropic's November 12, 2025 article "Improving frontend design through Skills", means Claude's sensitivity to guidance. The article says Claude is highly steerable with the right prompting: telling it to "avoid Inter and Roboto" or "use atmospheric backgrounds instead of solid colors" improves results immediately. It also names a practical challenge. The more specialized the task, the more context a developer needs to provide, and effective frontend guidance spans typography principles, color theory, animation patterns and background treatment.